**Q: What should I look at in the Zoom app's own settings when checking a webhook setup?**

Look at the event subscriptions. Step 4 of the webhooks preflight runbook in the Zoom plugin, found in Anthropic's knowledge-work-plugins repository, is titled "Confirm Event Subscription Setup" and has two items. First, Feature/Event subscriptions should be enabled in the app config. Second, the event types your integration requires should be both selected and saved. This check matters most when your endpoint hears nothing from Zoom, because the runbook's decision tree attributes the symptom of no events received to either a wrong subscription or an unreachable endpoint.